**Four elements of a specific financial prompt for Claude**

A specific prompt for financial analysis with Claude contains four things: company tickers, exact metric names, specific time periods and the desired output format. Claude has access to vast amounts of financial data through multiple sources, so these details tell it what to retrieve and how to present it. If the instructions are missing, the response may hold more data than the analysis needs, or it may leave out critical metrics.